`comment-resolution-checker` is an agent in the DataHub Skills plugin, which appears in the Claude marketplace. It is used to verify whether a PR (pull request) author has genuinely addressed previous review comments before the PR is reviewed again. As part of this check, the agent fetches the review comments and classifies them by type.